**Can an MCP tool skip the confirmation prompt?**

*Q: My MCP tool only fetches weather data. Is there a way to tell the app it's safe so users aren't asked to approve every call? If I mark it read-only, that's guaranteed to be honored, I assume?*

A: Tool annotations are the way to signal this in the Model Context Protocol (MCP), but they guarantee nothing. They can tell a host, the application that connects to your server, that a tool only reads data and that the data comes from an outside service. With that information a host can, for example, run the tool without asking the user to confirm each call. Annotations are hints, and a host should rely on them only for servers it trusts. In the Ruby MCP SDK the relevant ones include `read_only_hint: true` and `open_world_hint: true`.